**Q: Status flipped to "Not eligible yet." Can we reapply?**

That depends on what else the page says. On the Enterprise Frontier Safeguards (EFS, in beta) application page in the Verification Portal, Anthropic's site for applying to programs, **Not eligible yet** has two possible meanings. Either Anthropic didn't approve the application, or an approval that your company had has ended.

If the page says when you can apply again, wait until then and click **Apply again**. If it doesn't say when, click **Contact support**. These options apply to a company that applied from a software vendor's link for the requests that it sends through that vendor's product.